An administrator named Olu has a managed hook that blanks out text matching a pattern whenever a prompt is submitted. It also used to catch what Claude's scripts printed. After an update in November 2026, that script output comes through unchanged.

The cause is a change to Code Mode, the Claude Code mode in which scripts make tool calls. Claude Code 2.1.328 (November 19, 2026) changed Code Mode to no longer run UserPromptSubmit hooks on scripts' output. Managed hooks were included in the change, so Olu's hook gets no exception for being set by an administrator.

To redact that output, Olu uses a PostToolUse hook with `updatedToolOutput`. He moves the pattern-matching logic for script output into the PostToolUse hook and supplies the redacted text through `updatedToolOutput`.